**Is there a GUI for Claude Managed Agents, or is everything done through requests?**

There is one. The Claude Console has a visual agent builder for Claude Managed Agents at platform.claude.com/workspaces/default/agents/create/, where you create, test and iterate on agents. Its purpose is to let you adjust an agent's configuration interactively first and write code afterward. When the agent is ready, you run it from your own code through the API, so the Console handles the design phase and your application handles the actual runs. The Console agent builder is in beta on every model, and Managed Agents itself is a beta on the Claude API and on Claude Platform on AWS.